**Annotated bootstrap script for a polyglot repository that uses Claude on Amazon Bedrock**

The script below installs clients for Amazon Bedrock's `bedrock-runtime` endpoint in a repository whose components call Claude models numbered 4.6 or lower. On Bedrock those models don't support API version `2026-10-21`, the default of the latest Anthropic SDK, and can answer it with a 400 error.

```bash
# A. Python, Anthropic SDK
pip install -U "anthropic[bedrock]<2"

# B. Python, AWS SDK
pip install "boto3>=1.28.59"

# C. PHP
composer require "anthropic-ai/sdk:<1.0" aws/aws-sdk-php

# D. Go
go get github.com/anthropics/anthropic-sdk-go/bedrock
go get github.com/aws/aws-sdk-go-v2/service/bedrock

# E. Rust
cargo add anthropic --features bedrock
cargo add tokio --features macros,rt-multi-thread
```

**A and C** put a ceiling on the Anthropic SDK: below 2 for Python, below 1.0 for PHP. Each ceiling selects a release from before `2026-10-21`. The Composer line names a second package, the AWS SDK for PHP.

**B** sets a floor and no ceiling. Boto3 is an AWS SDK, the alternative to Anthropic's client SDKs. Code that calls `InvokeModel` through it supplies `anthropic_version` in the request body, so the Anthropic SDK's default never reaches those requests.

**D** has two lines with different jobs. The first brings Bedrock support from the Anthropic Go SDK. The second is AWS's Bedrock client, required by Anthropic's example that lists available models.

**E** can't solve the version problem at install time, because every Rust SDK release dates from `2026-10-21` onward. The Rust component handles it in code by setting the client's `anthropic-version` header to `bedrock-2023-05-31` when it calls a model numbered 4.6 or lower.